# Ask the platform team: can our Java client switch to Claude Mythos 5.2 by changing one string?

**Question.** Our Java service talks to Claude in Amazon Bedrock over `bedrock-mantle`, the endpoint that carries the Messages API. The setup is below. Can we edit the `.model(...)` argument to try Claude Mythos 5.2?

```java
import com.anthropic.bedrock.backends.BedrockMantleBackend;
import com.anthropic.client.AnthropicClient;
import com.anthropic.client.okhttp.AnthropicOkHttpClient;
import com.anthropic.models.messages.Message;
import com.anthropic.models.messages.MessageCreateParams;

void main() {
    AnthropicClient client = AnthropicOkHttpClient.builder()
        .backend(BedrockMantleBackend.fromEnv())
        .build();

    Message message = client.messages().create(
        MessageCreateParams.builder()
            .model("anthropic.claude-opus-5-5")
            .maxTokens(1024)
            .addUserMessage("Hello, Claude")
            .build()
    );
}
```

**Answer.** No. Handing `BedrockMantleBackend.fromEnv()` to `.backend(...)` is the right way to make the Java SDK's `AnthropicClient` call `bedrock-mantle`, but Claude Mythos 5.2 is not served there. Amazon Bedrock offers it only on `bedrock-runtime`, the other endpoint, which carries the `InvokeModel` and `Converse` APIs. Claude Fable 5.2 is in the same position.

Two Mythos versions are served on the endpoint your client already uses. Claude Mythos 5.1 is `anthropic.claude-mythos-5-1` and Claude Mythos 5 is `anthropic.claude-mythos-5`. Either ID fits into `.model(...)` while the rest of the builder chain stays as it is. The string is not the whole job, though: both models have limited availability, and their access status is "Active (verification required)".

The next time a model you want is absent from the `bedrock-mantle` model list, look for it on `bedrock-runtime`. AWS also keeps a documentation page titled "Endpoint availability by models" that tells you which endpoint serves which model.